**Two plugins, same name, different marketplaces, both enabled. Whose hooks win?**

Managed settings decide first, and load order decides otherwise. When two enabled Claude Code plugins from different marketplaces share a manifest name, just one copy "holds the name", meaning it is the one whose hooks run. If your organization's managed settings turn on one of the copies, that copy is the holder. If managed settings turn on neither, the name goes to whichever copy Claude Code loads first. The other copy still appears as enabled in `/plugin`, but its hooks are left out.